Under the title "Model deprecations," Claude Platform keeps the lifecycle status of every Claude model, Claude Fable 5 among them. A lifecycle status says where a model currently stands; for Claude Fable 5 it is Active (legacy), and the model is still available while Claude Fable 5.2 is the current Fable model. The page lives at https://platform.claude.com/docs/en/about-claude/model-deprecations and pairs each status with retirement commitments, so it serves as the lookup point for any Claude model a developer is using.